**Can we control which auto mode rules from Anthropic's side reach sessions on our Claude Code self-hosted runners?**

Yes, with `--server-auto-mode-lists <mode>` or `SELF_HOSTED_RUNNER_SERVER_AUTO_MODE_LISTS`, on Claude Code v2.1.295 or later. Anthropic's control plane can send auto mode classifier rule lists (`environment`, `soft_deny` and `allow`) with a session, and this setting picks which ones may reach it:

* `no-allow`, the default, applies `environment` and `soft_deny` and withholds `allow`.
* `all` applies all three.
* `none` applies none of them, which also drops the `soft_deny` restrictions.

An `environment` entry can make the classifier allow more, so the default doesn't rule out every loosening. Check the spelling, because an invalid value stops the runner at startup. Self-hosted environments are in public beta on Team and Enterprise plans.